**When a linked billing refusal has no specific code**

A handler that looks for a code such as `user_profile_billing_not_authorized` finds none on one Claude API endpoint, `/v1/chat/completions`. In the Claude Platform OAuth linked billing beta, a `402` or `403` from that endpoint shows `invalid_request_error` in `error.type` and places the error type, for example `billing_error`, in `error.code`. Branch on that field together with the HTTP status. The pair can't separate one `402` from the other or one `403` from another, which means each candidate error's causes need checking. Take the request ID for these refusals from `x-request-id`.